Replacing the previous partial answer with the latest one looks harmless, yet it can make the Claude API return a 400. During a long server-side tool turn (web search or code execution, for instance), the third response might open with the result of a call made in the second, and the API rejects the request if that call is missing. Append each partial response as its own assistant message and retain them all. The rule covers every response marked `pause_turn`, the stop reason for reaching the server loop's iteration limit.